Ryan Trattner, CTO and Co-Founder at the learning platform StudyFetch, was quoted in Anthropic's May 30, 2024 announcement of tool use for the Claude 3 models. He said Claude with tool use powered StudyFetch's live voice-enabled AI tutoring sessions and that the team had integrated tools into its platform within just a few days. "Since implementing Claude with tool use, we've observed a 42% increase in positive human feedback," Trattner said.